**Having Claude Code enforce a check before a turn ends**

Asking Claude to run a check leaves the final decision with the model. To take it out of the model's hands, let the Claude Code harness run a script at each attempt to finish a turn and treat exit code 2 as the signal to keep working. That mechanism is the `Stop` hook, whose command can be as short as:

```bash
pnpm tsc --noEmit 1>&2 || exit 2
```

Enforcement is not absolute. Structured output matching your schema is one exception. The block limit is another: after eight blocked stops in a row with no tool call between them, Claude Code overrides the next block.